A conference speaker privately reported a security flaw in Anthropic's Rust library for the Claude API, and she would like to describe it in an upcoming talk. She needs to work out when she can speak about it openly.

The security policy of the Anthropic SDK for Rust, in the anthropics/anthropic-sdk-rust repository, follows coordinated disclosure. Anthropic says that it will publish a security advisory on GitHub after a fix is available. Reporters are asked to refrain from public disclosure until a fix has been released or 90 days have passed from the initial report, whichever comes first.

For the speaker, this gives two possible dates. If a fix is released before the 90 days are up, the requested wait ends with that release. If no fix has been released, the wait ends once 90 days have passed, counted from her initial report.